Priyanka, who supports a finance team, needs the quarterly budget spreadsheet as an Excel file. After exporting it she finds one tab she never created, and the charts are gone.

Both results are expected when a Claude Sheet (an Artifact with `artifact_type` `claude_sheets`) is downloaded through the Compliance API's Download Code Artifact Content endpoint, `GET /v1/compliance/apps/code/artifacts/{artifact_id}/content`. The request has to set `multi_file_format=zip`. The response is a ZIP archive with no `files.json` and one file, `01-<id>.xlsx`, where `<id>` is an opaque identifier.

That workbook contains all of the Sheet's tabs. When the Sheet has dropdowns, one more hidden tab lists their options, which explains the extra tab. Charts, conditional formatting and comments are left out, among other things, so Priyanka should treat the file as the Sheet's data and not as a full visual copy.